Reviewing a colleague's lesson draft, a science department head finds lab steps, four short piles for sorting exit tickets, and a set of support ideas where one runs five lines and another runs five words. He wants to know how each set should be represented.

The `k12-lesson-plan-creation` skill in anthropics/k12-teacher-skills answers this in its rules for `lesson.json`, the file every lesson document is made from. A numbered sequence, such as procedure steps or the problem set, is a `list` with `ordered: true`; other lists are unordered. A `list` with a `label` is a titled enumeration of several discrete items. `cards` are for 2–4 parallel items of roughly equal length, such as exit-ticket sort buckets or tier summaries, so the four piles fit. Cards are never for long or unbalanced items, so the uneven support ideas go in a `list`.

```json
{"type": "list", "ordered": true, "items": ["Measure the water", "Record the temperature"]}
```